A systems administrator at an engineering firm is handed an inventory of the company's vendors, which includes Varonis, Mimecast and Sumo Logic. His manager wants him to mark which of them can connect to Claude before the firm widens its rollout.

He can mark all three. Anthropic's announcement dated May 21, 2026 names them among providers with integrations powered by the Claude Compliance API, the interface that gives enterprise security and compliance teams programmatic access to Claude conversation content and activity events. The list also includes BigID, Cato Networks, Cribl, Cyberhaven, Cyera, Elastic, Forcepoint, RelativityOne, Rubrik, SailPoint, Smarsh, Snyk, Tenable, Trellix and Vanta. Since integrations are available from over 100 providers, he should check any other vendor in his inventory against the full list in Anthropic's Help Center.